**Questions and answers about Chamelio in Claude**

*What is Chamelio, and who is it for?*
In its own description, Chamelio is an AI-native intelligence platform, and its intended users are in-house legal teams. It appears on the Claude marketplace with a connector that covers contract search, tracking and starting legal workflows, and questions to Chamelio's AI legal agent.

*What might a user type?*
Chamelio's listing gives three sample prompts:

1. "find our MSA with Acme and summarize the key terms"
2. "which NDA requests are still waiting on legal review?"
3. "start a new NDA request for Anthropic"

An MSA is a master services agreement and an NDA is a non-disclosure agreement. The first prompt looks up and summarizes a contract, the second checks on pending requests, and the third opens a new one.

*What can Claude report about ongoing legal work?*
It can see three things about tasks in Chamelio: which ones are in progress, the step each one is waiting on, and the people involved. The second sample prompt asks about the waiting step, in that case legal review.

*What happens to a question that covers many contracts?*
Claude can delegate it to the Chamelio agent, which is the platform's AI legal agent. Questions that span multiple contracts can be handed over this way, and so can comparisons.